**Checklist for a long afternoon of organization changes with the `ant` CLI**

Use this list when you hold the admin role in a Claude Console organization and need a token with the `org:admin` scope, the short-lived credential that manages the whole organization.

**Before starting**

- Confirm that the CLI is current. The sign-in needs the latest version, so hold the output of `ant --version` against the newest entry at github.com/anthropics/anthropic-cli/releases.
- On Windows, you can install the CLI in Windows Subsystem for Linux (WSL) with `curl -fsSL https://platform.claude.com/install/ant.sh | sh`. Signing in there means running your code there too, so that it finds the sign-in.
- Open a shell that you keep for administration, since the next steps alter environment variables.

**Signing in**

- Note which profile carries the asterisk in the listing, then run the rest:

```bash
ant profile list
unset ANTHROPIC_API_KEY
ant auth login --profile admin --admin
export ANTHROPIC_AUTH_TOKEN=$(ant auth print-credentials \
  --profile admin --access-token)
```

**While working**

- Expect the token to expire. Nothing renews the copy in `ANTHROPIC_AUTH_TOKEN`.
- At the first 401 responses, run the `export` command again. It gets a new token if the old one has expired.
- If 401s continue, repeat the same `ant auth login` command, then the `export`.

**When done**

- Close the shell, or keep it by unsetting `ANTHROPIC_AUTH_TOKEN` and setting `ANTHROPIC_API_KEY` again if you use it. The `unset` and `export` touched only this shell.
- Switch back to the profile you noted, because the login made `admin` the active profile for your other shells as well.